Late on a Friday, Sofia's scheduled script that lists her company's skills starts failing with HTTP 400. Her error handler logs only the status number, so every 400 looks identical and she can't tell one cause from another.

The Claude API's beta List Skills endpoint (`GET /v1/skills`) can return the general HTTP errors that any method may produce, plus two specific error codes: `claude_code_key_creator_not_member` and `organization_on_hold`. Both arrive with status 400, which is why the status alone doesn't distinguish them. The code is found inside the response body, as the value of `error.details.error_code`.

Sofia updates her handler to parse the body on failure, read `error.details.error_code`, and write that value to the log next to the status. She adds separate branches for those two codes and a fallback for the general errors.